**Reading an install result from a setup script**

Priya maintains the script that prepares laptops for new hires. It installs a Claude Code plugin and then searches the printed sentence for a success word, a check she doesn't trust.

Claude Code has a machine-readable result for this. Adding `--json` to `claude plugin install` puts one JSON object on the last line of stdout. Her script should parse that line alone, because Claude Code prints any command the marketplace declares ahead of it.

```bash
claude plugin install formatter@my-marketplace --json | tail -n 1
```

Three fields are always in the object: `command`, the subcommand that ran, such as `install`; `outcome`, either `ok` or `failed`; and `message`, a human-readable description of the result. Fields such as `pluginId`, `scope` and `failureCode` show up only when they apply, so the script has to tolerate their absence.